**Three measurement skills compared in Meta Ads Skills - Automations.app**

Three skills in the Meta Ads Skills - Automations.app plugin for Claude deal with measuring Meta advertising. They answer different questions and deliver different work.

| Skill | What it does | What it specifies |
|---|---|---|
| `meta-ads-ab-test-design` | Designs a Meta Ads experiment | A single variable, a meaningful conversion metric, guardrails |
| `meta-ads-attribution-reconciliation` | Reconciles Meta-attributed conversions with analytics and CRM | Explicit windows, conversion definitions, time zones |
| `meta-ads-cross-platform-reporting` | Builds a Meta performance scorecard for Facebook and Instagram | Stable metrics, breakouts, freshness |

The A/B test skill is concerned with design. Its product is an experiment in which one variable changes, the conversion metric is a meaningful one, and guardrails are in place.

Attribution reconciliation works between systems. On one side are the conversions attributed by Meta. On the other are analytics and the CRM, or customer relationship management system. The skill reconciles them by stating the windows, the definitions of a conversion, and the time zones explicitly.

Cross-platform reporting works between Meta's platforms. Its scorecard covers performance on Facebook and on Instagram, keeps its metrics stable, and includes breakouts and freshness.

Conversions appear in two of the three descriptions, in different roles. In test design a conversion metric is part of the experiment, while in reconciliation the conversions are the figures being reconciled.